**Comparison: what three Claude Agent SDK cookbook agents may touch**

Three recipes in the `claude_agent_sdk` folder of Anthropic's Claude Cookbooks repository handle tool access in different ways.

| Recipe | Job | Access | Control |
|---|---|---|---|
| 03: The Site Reliability Agent | Investigates production incidents, diagnoses root causes, applies fixes and documents results autonomously | Read-write: edits configuration files, restarts Docker services, verifies fixes | PreToolUse hooks validate write operations |
| 06: The Vulnerability Detection Agent | Threat-models a C target, hunts memory-safety bugs and triages findings into a report | Searches with the built-in `Read`, `Grep` and `Glob` tools | Built-in tools replace hand-rolled file access |
| Build a Scheduled Repository Reviewer (standalone) | Reviews a repository on a schedule | Read-only | `tools` and `allowed_tools` are both restricted, and turns and spend are capped |

Recipe 03 deliberately goes past read-only observation. It lets the agent write and checks the writes with safety hooks, using tests such as pool size ranges and config sanity checks.

The Scheduled Repository Reviewer removes writing altogether. It relies on a distinction between two settings: `tools` determines which built-in tools exist, while `allowed_tools` determines which of them run without prompting. With both limited to `Read`, `Glob` and `Grep`, the agent has no write tool. Because the job is unattended, the recipe pairs pre-approved tools with `permission_mode="dontAsk"`, and it bounds each run with `max_turns` for turns and `max_budget_usd` for spend.

Recipe 06 (`06_The_vulnerability_detection_agent.ipynb`, companion code in `vulnerability_detection_agent/`) uses the same three file tools for its agentic find loop. Its end product is a report that a reviewer can act on.